# Faults and fixes in a draft earnings preview

Before a report is finalized, the `earnings-preview-single` skill requires Claude to run a completeness check. The skill comes from the partner-built S&P Global plugin in Anthropic's `financial-services` GitHub repository and produces an HTML report whose numbers link to appendix rows. The first four faults below are the check's targets, and the fifth comes from the writing guidelines.

**An unlinked number in the body.** Wrap it in `<a href="#ref-N" class="data-ref">`, where N identifies its appendix row.

**A bare label.** A row that says only "S&P Capital IQ" needs the function call detail, for example:

```
S&P Capital IQ — get_prices_from_identifiers(identifier='WMT', periodicity='day')
```

**A formula without links.** Hyperlink each component. The skill's illustrative gross margin entry divides gross profit by revenue:

```html
Gross Margin = <a href='#ref-5'>Gross Profit $37.2B</a> / <a href='#ref-1'>Revenue $152.3B</a> = 24.4%. Source: S&P Capital IQ (calculated)
```

Its year-over-year (y/y) growth entry subtracts the year-ago quarter from the current one and divides by the year-ago quarter:

```html
Revenue y/y growth = (<a href='#ref-12'>Q3 FY26 Rev $165.8B</a> - <a href='#ref-3'>Q3 FY25 Rev $160.8B</a>) / <a href='#ref-3'>Q3 FY25 Rev $160.8B</a> = +3.1%
```

A third sample, last-twelve-months P/E, divides price by four quarterly EPS figures added together.

**A Kensho claim with no URL.** Add the link that Kensho Grounding's `search` tool returned.

**Vague or neutral prose.** Replace "strong revenue growth" with specifics such as "$52.4B revenue, up 5.2% y/y". A draft that only summarizes should be reworked to take a view on what is expected, what matters and why, with data behind each opinion.